**Workflow code stays out of the client's view**

The workflow's code, meaning the program an agent writes to run and combine other agents, isn't shown to a Claude Managed Agents client (beta), although the client can ask the agent for the workflow. Two more items are hidden: the tool calls with which the agent starts and manages runs, and the result that each thread hands back to the workflow.